Billing is an admin permission area in Claude Enterprise custom roles that applies to members whose role is set to "Custom." At View, the member can read plan details, seat counts, invoices, billing addresses, and usage spend. At Manage, the member can also change seats, update payment methods, edit billing addresses, and configure spend limits and extra usage. Either level opens two pages in organization settings: Billing (plan, seats, addresses, and invoices) and Usage (spend limits, credits, and extra usage).